**Finding out who changed a session, and when**

To learn when a beta Managed Agents session on Amazon Bedrock was reconfigured and by whom, look in its event list for the event that records an update touching one or more fields. Its timestamp, `processed_at`, marks the moment the change was applied, and its caller identity, `sent_by`, names who made it, or is null if nobody was recorded. Expect the new settings to govern the session starting with the next turn. That event has the type `session.updated`.